**Justifying an engineer's time**

Rachel manages a team that ships a Model Context Protocol (MCP) client. One engineer asked for hours to take part in the community's authorization work, and Rachel wants to know what tangible results come from it.

The MCP Authorization Interest Group counts as its outputs the drafts and demos that pass through it. These are authorization SEPs and ext-auth specifications with the group's feedback recorded, reference implementations and conformance scenarios, interoperability and deployment reports, and published meeting notes. It describes success in two ways. Authorization proposals should arrive at Core Maintainer review having already absorbed cross-topic feedback, and shipped extensions should gather independent implementations that interoperate. Rachel's engineer could contribute directly by bringing a deployment report or by pairing the team's client with another implementation and reporting the result.